`ReferenceError: __dirname is not defined` is all that a comic-shop owner sees when he runs his new cataloguing tool. The TypeScript file is supposed to load a cover scan from disk and send it to the Claude API for a description, and it builds the path this way:

```typescript
// Throws at runtime in an ES module
const cover = fs.readFileSync(path.join(__dirname, "cover.png"));
```

The fault lies in the module format. His project uses ES modules (ESM), where `__dirname` and `__filename` are both undefined, so using either one throws at runtime. The Claude request is never reached. `path.join(__dirname, ...)` should never appear in an ESM `.ts` file. When the scan sits in the folder that he runs the tool from, a bare relative path replaces it:

```typescript
const cover = fs.readFileSync("./cover.png");
```

For a path relative to the script itself, the directory comes from `import.meta.url`.